**Our environment is a bit particular. Is there anything that gives me Claude Code deployment instructions for our situation rather than a generic document?**

Yes, that is the purpose of the deployment wizard on Claude Academy's "Set up and govern Claude Code" page. You answer a few questions about your organization's environment, and the wizard returns a Claude Code deployment guide tailored to those answers. It appears among the rollout planning resources with a "Start here" link, so it is a sensible first step. The enterprise admin guide on the same page complements it by laying out the phases of a Claude Enterprise rollout as a whole.